**Q: I was using Record a skill in Cowork, locked my screen and went off for a long lunch. Will it have kept recording, and will my recording still be there?**

It won't have kept recording, and whether it survives depends on how long you were away. Claude Desktop v6.28899.2 (2026-11-19) changed Cowork's Record a skill to stop recording when the screen locked, when the computer went to sleep or, on Mac, when you switched users. The stopped recording then waited for you to choose Done or Discard, and it was discarded after an hour. If lunch ran past an hour, expect to record again. Next time, choose Done before you step away.